Halfway through a run to find new clients, the HubSpot connection of a small staffing agency stops working. The owner needs to know what broke and wants to choose what happens next.

The grow-pipeline skill in Anthropic's small-business plugin covers this case among its approval gates. If a connector fails, meaning a link to an outside tool such as Apollo, HubSpot or the mail connector, Claude is told to name the one that failed and ask the owner to pick from three options: retry, fall back to files, or stop.

Falling back to files is a workable choice because the skill also runs with no connectors. Web research and an uploaded customer CSV go in, a ranked list and drafted outreach come out for sending by hand, and the log lives in a spreadsheet.